"UI Customization Confusion (Web)" is the part of the Zoom plugin's Meeting SDK troubleshooting guide that handles questions about hiding the passcode or invite URL or removing built-in controls. It gives three steps. Confirm whether the app uses Client View or Component View of the Zoom Meeting SDK for web. Prefer supported customization options, for example `customize.meetingInfo` in Component View. Avoid brittle CSS hacks unless no supported alternative exists.